Making sophisticated multi-step work accessible through conversation is the direction that Anthropic set out for itself in a September 9, 2025 announcement. It described a split in which context and strategy come from the user and the technical implementation falls to Claude behind the scenes. Anthropic said Claude thereby becomes an active collaborator instead of an advisor, and credited the change to the private computer environment in which Claude runs code for its file creation feature.